One configuration can fill both result slots at the end of a measured latency search on a Claude API workload. The slots are the fastest eligible setup costing no more per task than today's, and the fastest eligible setup inside the user's cost ceiling. If that ceiling allows nothing above current cost, both slots draw on the same candidates and name the same winner, which should be stated plainly. The overlap is certain whenever the cost limit per task is no higher than today's cost.